**How do I make sure nothing from our Claude Enterprise MCP tunnel keeps running under Docker Compose? I suspect a colleague once started it under a second project name.**

From the install's deployment directory, stop the tunnel client and then remove the containers:

```bash
docker compose stop tunnel-client && docker compose down
```

To check your suspicion, run `docker compose ls -a`. If it lists other projects from this same directory, each one needs the stop command too, with `-p <name>` placed after both occurrences of `docker compose`:

```bash
docker compose -p <name> stop tunnel-client && docker compose -p <name> down
```

Also take any daily renewal of this install off the host's schedule.